**What exactly ends up in the zip when someone exports from Claude Desktop on 3P?**

An export file from Claude Desktop on third-party (3P) holds these items:

- Sessions, along with their attached and output files
- Projects and their files
- Memory, scheduled tasks, saved skills, uploaded plugins, and some app preferences
- Designs and slide decks
- For local MCP servers, the commands, arguments, and names of environment variables
- Paths of the other folders that projects use, and of the folders and files that scheduled tasks use

That list narrows sharply when an administrator sets `allowedOrganizationUuids`. The file then carries only sessions, their files, and project names and instructions. App version matters too: releases before 4.23118.0 export just sessions, their output files, and project names.